**Briefing: how `/gaps` divides its work with gap-surfacer**

*What it is.* The `gaps` skill is the open gaps tracker of the Regulatory Counsel plugin, regulatory-legal, which Anthropic publishes in its claude-for-legal GitHub repository. Users call it as `/gaps` to see which gaps have been flagged and are not yet closed. The gaps come from the plugin's comparison of new regulations with the user's policy library.

*Why the skill file is short.* It contains four numbered steps and a pointer to a second skill, the gap-surfacer reference skill. Claude is instructed to load gap-surfacer before doing substantive work, because the details are kept there:

- the detailed schema of the gap tracker
- the format of the status report
- the logic for notifying gap owners, which requires confirmation for each send, with no exceptions
- the cadence of reminders
- the close and risk-accept modes
- the consequential-action gate

On the last item, the plugin's README says that consequential actions such as filing, sending and executing are gated behind explicit confirmation.

*How the split looks in practice.* Risk acceptance shows the pattern. A user runs the skill with the accept flag and a gap's identifier in place of `GAP-ID`:

```
/gaps --accept GAP-ID
```

For this case the `gaps` skill gives Claude a one-line instruction: record the rationale for the risk acceptance, record the acceptor, and move the gap's status to risk-accepted. The fuller description of the risk-accept mode, and the schema of the tracker being updated, are found in gap-surfacer.